Solo lawyers neither run reserves nor escalate to a general counsel, according to Anthropic's litigation-legal plugin (claude-for-legal repository), and the decisions behind those in-house practices appear for them as client-facing economics. The plugin's setup interview therefore swaps out three in-house topics for solo users: risk calibration, reserve methodology and the settlement authority ladder. Their replacement in the `/cold-start-interview` skill's solo path is Section S2, named "Client expectations and economics".